`/legal-builder-hub:skill-installer`, the installer in the `legal-builder-hub` plugin, checks one file before it fetches anything, and that file is not the CLAUDE.md profile:

```
~/.claude/plugins/config/claude-for-legal/legal-builder-hub/allowlist.yaml
```

Because of this, the plugin's `cold-start-interview` skill writes the user's allowlist into that YAML file. Recording the answer only in the profile would leave the installer looking at an empty allowlist. It would then fall back to permissive mode without saying so, whatever the user had chosen.